Using the `anthropic` crate with a cloud platform means enabling the cargo feature for that platform. The crate's features are additive, and its docs mark each item with the feature it needs. Which methods a given platform supports is set by a list that a maintainer keeps in the generator's config. In code, the platform appears as its own module with its own `Client` type, and Anthropic's Rust SDK places these modules under `platforms`.